**Q: We're picking among the top-end Claude models (Fable, Mythos, Opus 5.6, Sonnet 5.6) for very long reports. How much output can we count on?**

Plan on 128K tokens per request for all of them, with thinking and text sharing that amount.

For Claude Opus 5.6, Claude Sonnet 5.6 and Claude Mythos Preview, the extended output beta, which lifts the maximum in batches on certain models, is explicitly not available. Claude Fable 5, 5.1 and 5.2 and Claude Mythos 5, 5.1 and 5.2 likewise have a 128K maximum, and no batches beta ceiling is listed for them, so there's no higher number to design around. If a report has to exceed 128K, Claude Opus 5.5 and Sonnet 5.5 are among the models that reach 300K in batches with the beta.